**The result message's `subtype` in the Claude Agent SDK**

The `subtype` field on a result message tells you how a Claude Agent SDK `query()` run ended. A successful run carries `success`, and a failed run carries a value such as `error_during_execution`. Read the field inside the message loop, because a single-shot `query()` throws after it yields an error result. This TypeScript example logs it:

```typescript
import { query } from "@anthropic-ai/claude-agent-sdk";

try {
  for await (const message of query({
    prompt: "Find and run the appropriate database query"
  })) {
    if (message.type === "result") {
      console.log(message.subtype);
    }
  }
} catch (error) {
  console.log(`Session ended with an error: ${error}`);
}
```